Marcus installed automatic vulnerability checks for himself on his laptop, and he now wants a break from them. On his work machine the same checks are active, yet his attempt to switch them off from the plugin menu was rejected.

The checks belong to Claude Code's security-guidance plugin. On the laptop, where it sits in his user scope (installed for him rather than for one project), he pauses it at the Claude Code prompt:

```text
/plugin disable security-guidance@claude-plugins-official
```

To remove it from his user scope instead, he runs:

```text
/plugin uninstall security-guidance@claude-plugins-official
```

Managed settings explain a refusal like the one on his work machine. When the plugin was enabled that way, `/plugin` refuses both **Disable plugin** and **Uninstall**.